**My understanding is that Grab turned to AI because it was growing fast and had a huge number of merchants to support. Did anyone at Grab say so?**

Yes. Chris Collard, Product Manager at Grab, described that challenge in Anthropic's case study on Grab's Claude-powered Merchant AI Assistant. His words were: "One of our challenges stems from our rapid growth and extensive merchant network across Southeast Asia. We identified a crucial need: providing consistent, high-quality support to our merchant partners at scale." Collard presented this as one of Grab's challenges, and the need he named combined consistency, quality, and scale.